"Who do we ask to switch this on?" A developer at an international charity has typed that into a ticket. She plans a script that labels each claude.ai project with the grant that funds it, and she has blocked out a week to wait for activation.

No activation step exists. The Admin API for project tags, which is in beta, lets her script set labels (project tags) on claude.ai projects, and an eligible Claude Enterprise organization has access with nothing to turn on. What she should check is eligibility, which the Claude Help Center article "Track spend by cost code with project tags" covers: https://support.claude.com/en/articles/18251257-track-spend-by-cost-code-with-project-tags

Access is separate from setup. An organization owner still creates the tag key, the category to report on, on the tags page at https://claude.ai/admin-settings/tags before the script sets values.